A solar installer's developer hard-codes request ceilings in a config file and guesses which one applies when her plugin tooling is throttled. A refused marketplace check puzzles her most, since two ceilings cover that call.

The response tells her. The Plugins API for Claude Enterprise organizations includes `anthropic-ratelimit-requests-*` headers that describe the limit applying to the request. Two cases need attention:

- On marketplace validation, which checks marketplace content before it is connected, the headers describe its 10-requests-per-minute limit, although validation also counts toward the 300 reads per minute.
- On a `429`, they describe whichever limit refused the request.

So the headers on her refused validation show whether the validation limit or the read limit stopped it. Logging every header with that prefix beside the endpoint and status replaces the guesswork. The wait itself comes from `retry-after`, given in seconds.